Update a Telemetry Destination, a beta Claude API endpoint that edits an organization's OpenTelemetry export target, can be called with curl by posting a JSON body with `-d`:

```bash
curl https://api.anthropic.com/v1/organizations/telemetry_destinations/$DESTINATION_ID \
    -H 'Content-Type: application/json' \
    -H 'anthropic-version: 2026-10-21' \
    -H "Authorization: Bearer $ANTHROPIC_API_KEY" \
    -d '{}'
```

The empty body is a placeholder, since a real request must send at least one field. The `anthropic-version` and `anthropic-beta` headers are optional for this endpoint.